**SEP-2106 migration path: existing servers and old clients**

The migration path in SEP-2106, the Final Model Context Protocol (MCP) proposal created 2026-01-06 that relaxes tool schemas toward JSON Schema 2020-12, asks nothing of servers that keep their current behavior: no migration is required to work as before. Old clients also continue to work against object-only servers. Extra work arises for a server when it chooses to return array or primitive `structuredContent`, in which case it must also emit a `TextContent` block with the serialized JSON as a fallback.